The writing style guide, draft preferences, and scratchpad of Claude for Outlook, part of Claude for M365, are kept on the user's device. They are not synced between devices and are not backed up on any server. The scratchpad does leave the device, because every message the user sends in Outlook includes it. Users can delete this data from the device, with exceptions: saved conversations can still hold scratchpad text, and anything already sent to the deployment's model endpoint cannot be deleted this way.